The `thinking` parameter can be omitted on Claude Opus 5.6, Claude Sonnet 5.6 and Claude Opus 5.5, because thinking is always on for these models. Sending `{ type: "adaptive" }` is equivalent to leaving it out. The Claude API returns a 400 for `{ type: "disabled" }` at every effort level, and also for a thinking budget. This Ruby SDK call runs with thinking on:

```ruby
client.messages.create(
  model: :"claude-opus-5-6",
  max_tokens: 16000,
  messages: [{ role: "user", content: "Solve: 27 * 453" }]
)
```